**Compose stack or Helm charts: what each is for**

Docker Compose and Helm cover different stages of self-hosted Claude Managed Agents. The Compose stack runs everything on one machine and serves plain HTTP, and it is meant for development only. Helm is the production route: the release includes two Helm charts, which are deployed on Kubernetes, and Anthropic recommends them for production. A Compose stack that has run a first session successfully is still a development setup.